One Claude organization at a payments-hardware maker handles two kinds of traffic: an internal helper that drafts firmware release notes, and requests made under an Anthropic access program that the security team joined. The organization has Legacy zero data retention (Legacy ZDR). After a recent approval, the developer is ready to mark all of the traffic as covered.

The approval came from the Enterprise Frontier Safeguards (EFS, in beta) application and brought a data retention exemption, which lets an internal-use organization with Legacy ZDR and without HIPAA readiness use supported Covered Models (models that require data retention) under Legacy ZDR. The security team's program is the Cyber Verification Program. An exemption obtained through this application doesn't cover Cyber Verification Program requests, so the developer should list those as outside it. EFS itself is a different matter: it can be combined with the Cyber Verification Program.